**When a large company list overwhelms a Claude analysis**

Sending Claude 50+ companies in one financial analysis prompt carries two risks. The output may be too overwhelming to use, or the whole analysis may fail. If your list is that long, split it so that each request covers between 5 and 10 companies, run the groups separately, and merge what comes back. Controlling request size in this way is known as scope management.